**Q: I know late results from Claude's async tools are appended at the end of `messages`. Are there cases where sending one still invalidates the prompt cache?**

Yes, and both cases depend on the response that precedes the late result (a result you send for an async call after the conversation has moved on).

1. **Empty or missing response.** If Claude's response was empty, or you left the response out of `messages`, a late result can invalidate the cache from the previous result on.
2. **Response ending at a `compaction` block.** A late result sent right after such a response can invalidate the cache from the call's latest result before that block on.

Outside cases like these, a late result in the Messages API usually leaves cached content untouched.